Two runs 5 minutes apart that each read the previous 4 hours cover nearly the same period. That overlap is built into the scheduled read of Security posture activities from Anthropic's Compliance API Activity Feed, where every run re-reads a fixed look-back window. Without a filter, one activity would be stored on many runs. The integration therefore must keep a set of stored identifiers and skip any activity it has already seen, deduplicating on the activity's `id` field.